Sofia watches the Claude budget at a design agency. She knows a developer could merge a small YAML file into a repository's default branch and start billed model runs, and she has been scanning repositories by hand for new ones.

The file is `.claude/approvals.yml`, the policy file that turns on Claude Approvals, a check that reports who still has to approve a GitHub pull request. Once it is on the default branch, Approvals can start billing.

Sofia can stop scanning if an Owner, or someone with the Claude Ship Admin permission, turns Approvals off for the whole Claude organization: **Organization settings > Claude Ship**, then **Block globally** in the **Approve** row. After that, Approvals stays off even when a policy file merges later. Clicking **Allow policy files** in that row turns it back on.